The founder of a pet-care startup wants feedback from a narrow group: cat owners who travel often. She has two concerns, namely how many such people a study could reach and how to recruit them.

She runs research on Remesh, a platform for structured conversations with hundreds of real participants at once. The Remesh connector for Claude supports recruiting targeted audiences as part of designing and launching a study, and it includes two audience tools: `estimate_audience_count` and `apply_recruit_audience`.

The names line up with her two concerns. `estimate_audience_count` refers to estimating the size of an audience, and `apply_recruit_audience` refers to applying an audience to recruit. Recruiting sits alongside the connector's other launch work, such as refining questions and scheduling the conversation. Using the connector requires a Remesh subscription.